Ramp limits cap how fast an Anthropic organization's token usage on a model can grow, and they apply to Claude Models on Google Cloud (Anthropic managed). They sit alongside the offering's rate limits, which Anthropic manages. A team planning a sharp increase in traffic to one model therefore has two constraints to consider: the rate limits themselves, and the ramp limit on the pace of growth.